**I edited `REVIEW.md` in my feature branch, but Claude's review of that same PR ignored my new rules. Why?**

That is how Code Review works. `REVIEW.md` is the file in your repository that tunes what Code Review, Claude's GitHub pull request reviewer on Team and Enterprise plans, flags. A review takes those instructions from the base branch or the default branch. It never takes them from the changes that the pull request itself contains, so a pull request can't rewrite the `REVIEW.md` rules that it's reviewed under. For your new rules to be followed, the updated file has to be on the base or default branch.